After an MCP server restarts, a client that polls an event type fed only by `emit()` calls gets `truncated: true` and a new cursor, and whatever was emitted while the server was down is lost for good. Push-only upstreams promise no more than that. SEP-3415, the MCP Events Extension created 2026-10-05, gives the reason in its non-normative SDK guidance: for emit-only event types, the position marker that clients hold is a process-scoped, buffer-local sequence number, so no cursor outlives the process.